Backup restores on a self-hosted Claude Managed Agents server roll back the state of scheduled deployments, the agents set to run at fixed times. Any pause or archive applied after the backup was taken is undone, so schedules you had stopped can start sessions again. Pause the restored schedules first, and only then start a server.